Granting coworkers access to a Google Cloud key works every time for the developer of a marina's Claude-based berth-booking assistant. The same grant for Anthropic's service account gets refused.

One cause to check is domain restricted sharing, a policy the Google Cloud organization can enforce under the name `constraints/iam.allowedPolicyMemberDomains`. Where it is enforced, it blocks the grant to Anthropic's service account that Claude's customer-managed encryption keys (CMEK) need on the Google Cloud KMS key.

There are two ways past it. The marina's Google Cloud administrators can add a project-level exception, or they can allow Anthropic's Cloud Identity customer ID. That ID has to be requested by contacting Anthropic. With either change in place, the developer can retry the grant to `anthropic-cmek-client-us@gcp-anthropic-cmek-clients.iam.gserviceaccount.com`, the only address to use for this purpose.